**We let users edit an earlier message and carry on chatting. How does cache diagnostics treat that?**

As `messages_changed`, provided the model, system prompt and tools match the previous request. On the Claude API, cache diagnostics reports that type when an earlier entry in `messages` was altered, reordered or removed. Adding new turns at the end doesn't trigger it.

An edit feature changes history by design, so expect the result on that turn. When it appears without an edit, look for truncated history, or for assistant turns and `tool_result` blocks that your code re-serialized differently on resend. The remedy is to treat history as append-only and to echo assistant `content` and tool results back verbatim.